The Enterprise-Managed Authorization flow of the Model Context Protocol (MCP) begins with a login phase. The MCP client redirects the browser to the enterprise identity provider (IdP), where the user logs in. The IdP returns an authorization code to the browser, which passes it to the client. The client sends the IdP a token request containing that code and receives an ID Token. At this point the user is logged in to the MCP client, and the client stores the ID Token.